All the other skills in the Recruiter BFF job search plugin for Claude reuse a common set of searches, and one skill creates them. A request such as "help me start a job search" or "set up my job search" calls for that skill, which begins with the job seeker's resume and gets the search established. Its name is job-search-setup.